A data engineer kicks off a long migration in Claude Code and walks to lunch. Her workaround is a kitchen timer: every twenty minutes she returns to her desk to see whether Claude needs her.

Claude Code 2.1.110, released April 15, 2026, added a push notification tool that let Claude send mobile push notifications. It worked only when two things were enabled together: Remote Control, the feature for reaching a session from mobile or web clients, and the config option named "Push when Claude decides". One of the two was not enough. As the option's name says, Claude decides when to send a push. With both turned on before leaving, the engineer could carry her phone and leave the timer behind.